**Q: I read that I can show participant video with the Zoom Video SDK on Windows without converting YUV frames myself. True? I was dreading that part.**

A: True. The Zoom Video SDK for Windows offers two ways to render video, and one of them, the Canvas API, has the SDK draw directly to your HWND (your window handle) with no YUV conversion needed. The Zoom plugin's video-sdk/windows skill recommends it for most use cases, including standard applications. The skill credits the Canvas API with optimized, hardware-accelerated rendering, no artifacts and simple code. It also cites better performance from skipping CPU-intensive YUV conversion, automatic scaling when the window is resized, and built-in aspect ratio handling.